**Which browser action name should I gate to catch purchases?**

*I want a human sign-off before my Claude agent buys something, sends a message, or accepts terms. I'm looking for the member to check in `confirm`.*

No member name identifies those steps. In the browser toolset (beta, Anthropic Python and TypeScript SDKs), a member is one browser action, and purchases, sent messages and accepted terms all happen through everyday ones such as `left_click` and `type`. Your `confirm` callable, which approves or refuses each call, can't single them out by name.

A callable that asks only about `javascript_exec` and `file_upload` would approve them silently. For a person to review such actions, ask about the ordinary members as well, for example by widening the set of names that trigger a question:

```python
GATED = {"javascript_exec", "file_upload", "left_click", "type"}
```